The Anthropic Computer Use Demo's suggested method for Bedrock authentication, listed as Option 1 in its README, uses the host's AWS credentials file together with an AWS profile. The `docker run` command sets `API_PROVIDER=bedrock`, forwards `AWS_PROFILE`, sets `AWS_REGION=us-west-2`, and mounts the host's `$HOME/.aws` directory at `/home/computeruse/.aws` inside the container.

```bash
export AWS_PROFILE=<your_aws_profile>
docker run \
    -e API_PROVIDER=bedrock \
    -e AWS_PROFILE=$AWS_PROFILE \
    -e AWS_REGION=us-west-2 \
    -v $HOME/.aws:/home/computeruse/.aws \
    -v $HOME/.anthropic:/home/computeruse/.anthropic \
    -p 5900:5900 \
    -p 8501:8501 \
    -p 6080:6080 \
    -p 8080:8080 \
    -it ghcr.io/anthropics/anthropic-quickstarts:computer-use-demo-latest
```